Two colleagues at a furniture retailer have different complaints about their Claude API integration. One generates product listings that always finish with the same closing tag and wants nothing produced after it. The other sees long, useless replies whenever a supplier sends a broken record.

Stop sequences address both cases. A stop sequence is a string, passed in the `stop_sequences` parameter, that halts generation when it appears in Claude's output. It is useful when you know exactly what the tail of a valid response looks like, so the first colleague registers the closing tag that ends every listing. It is also useful for catching and preventing runaway errors, so the second colleague instructs Claude to emit a marker such as `<CANNOT_REVIEW>` when a record is unusable and registers that marker. Each of them keeps `max_tokens` in place as a hard ceiling on length.